Halfway through updating help articles stored in a repository, Claude posts in Ingrid's Slack thread: "I hit an authentication error and couldn't finish this turn." Ingrid, a technical writer, worries that the edits are gone and that her login has expired.

In Claude Tag, this message means Claude's own request failed an authentication check partway through the turn. Claude stopped at that point and kept the work done so far, so her edits aren't lost.

The cause is usually temporary, such as a GitHub rate limit on the session's requests, and a retry a few minutes later clears it. Ingrid waits, then mentions Claude in the same thread. If the message repeats, the session likely can't reach a repository it needs, and the channel's GitHub repository access is the thing to check.